Permanent deletion of local work idle for 30 days, or for the configured cleanup period, can follow when a member gains Claude Code access in a Claude organization under the HIPAA configuration, whether unified or earlier. For that reason the member should make a backup before access is given. The warning extends to seat changes: it covers switching a member from a **Chat** seat to a **Chat + Claude Code** seat.